The **Create workspace** flow in the Claude Console may ask a question about your end users when you set up a workspace with Enterprise Frontier Safeguards (EFS). Answer it using the test for promptable and non-promptable offerings. An answer of **No** leads to a choice: pick a user profile for your whole application, or let setup create one, which sends Anthropic your answer.